**Q: In Claude Academy's Pluto example for Claude Enterprise, why doesn't Payments-eng get Claude Code with Engineering and Platform? Was it left out by mistake?**

The delay is deliberate. Pluto, the example organization, has a constraint in its rollout objective: no security escalation from Payments & Trust. To honor it, Pluto holds Claude Code back from the Payments-eng group until its visibility reporting is in place. Engineering and Platform receive Claude Code because their daily work is writing code, while Payments-eng waits. The group isn't excluded for good. Its grant is timed to arrive after the reporting exists, and Pluto's constraint holds throughout the wait.